**Worked example: revising a draft handoff entry**

The `oncall-handoff` skill (claude-tag-oncall plugin, repository anthropics/claude-tag-plugins) writes the report handed from one oncall engineer to the next. This exercise applies four writing rules from its report template to an illustrative draft, using the sample checkout-api figures that the template itself provides.

Draft: "Last night I saw lots of checkouts failing for a while, so I rolled back. Thanks @`<name>`." The draft also lists the incident's alert as a row in the alerts table.

**Vague words.** "Lots" and "for a while" are qualitative. The "Quantify" rule swaps such words for the figure and its time window and links the place the figure came from, so the entry says ~2.7k failed checkouts over 42 min, with a link.

**Sentence subjects.** The draft is about what the engineer did. The template makes the system and the customer the subjects and keeps the oncall engineer out of that role, so checkout-api opens the sentence.

**Time and names.** "Last night" is relative, whereas the template wants absolute times with a timezone. The @-mention goes too, because names appear as plain text.

**The duplicate alert.** Each item has one home. Since this alert belongs to the incident, it is counted there and the table row is removed.

The revised entry starts with the template's incident heading, which holds the absolute times:

```
**`<date>` `<short title>`** (`<SEV>`, `<start>`–`<mitigated>` `<tz>`) — `<thread link>` ·
`<incident channel link, if one exists>`
```

Its body then reports that checkout-api had ~2.7k failed checkouts over 42 min `<link>`, fixed by rollback `<link>`.